**Which type holds raw streaming events in each Agent SDK language**

With partial messages turned on, the Claude Agent SDK passes along raw Claude API streaming events inside a wrapper object, under a field called `event`. Anyone moving code between languages will find that the wrapper is named differently. TypeScript code recognizes it by `type: 'stream_event'`, and the type is `SDKPartialAssistantMessage`:

```typescript
if (message.type === "stream_event") {
  const event = message.event;
}
```

Python code imports the wrapper from `claude_agent_sdk.types`, where it is called `StreamEvent`.